`stop_reason` is the field on a Messages API response that says why Claude stopped. A Model Context Protocol (MCP) client should inspect it, since a refused or cut-off reply could otherwise look like an empty answer. The Python client in the 2026-07-28 MCP client tutorial gives special handling to three values, `tool_use`, `max_tokens` and `refusal`. Any other value, usually `end_turn`, counts as a complete reply. After the refusal and cut-off cases are handled, this check ends the loop:

```python
if response.stop_reason != "tool_use":
    # The API rejects an empty assistant message, so an empty reply isn't kept.
    if response.content:
        self.messages.append({"role": "assistant", "content": response.content})
    break
```